An IT manager at a game studio has been asked for a readiness checklist before all Claude Code traffic moves through one company-run server. He wants to know what must exist on day one.

That server is an LLM gateway, which forwards Claude Code's requests to a model provider. Rolling one out for Claude Code has three prerequisites:

1. A gateway deployed on the studio's infrastructure. It serves HTTPS at the exact address that developers will receive, not at an address that redirects to it, and it is configured to route Claude model names to the provider.
2. A provider credential that the gateway forwards with.
3. A way to deliver settings files to developer machines, such as MDM (mobile device management) or configuration management.

His studio has the server and the credential but no way to deliver files, so the third item is his remaining gap.